**What a `BetaMessageBatchResult` contains**

A `BetaMessageBatchResult`, the processing result for a request in the Claude API's beta Message Batches API, carries different content depending on what happened to that request. If processing was successful, it contains a Message output. If processing failed, it contains an error response. If processing was not attempted, it contains the reason, such as cancellation or expiration.